Better answers and fewer tool errors were the reasons Anthropic lowered a Messages API sampling default from 0.999 to 0.99 on May 22, 2025, for all Claude models. The parameter in question is `top_p`, which controls nucleus sampling. A developer who prefers the earlier behavior passes 0.999 explicitly. That release also allowed requests with extended thinking turned on to use a `top_p` value in the range from 0.95 to 1.